# Three Ways a Rising Eval Score Can Mislead

The `/claude-api hillclimb` workflow improves a Claude-powered app by repeating one cycle against a fixed eval: run it, read the failures, change something, run it again. The score guides every decision, so several setup rules exist to keep it meaningful.

**The measuring instrument moves.** If the runner script or the grader is edited without review, later rounds are scored by a different eval while looking comparable to earlier ones. The workflow's harness-approval gate turns that situation into a stopped round. The gate sees only the files it digests, which are those listed in `_state.json.harness_paths`, so the list has to cover everything the eval command executes.

**The eval answers a different question.** When the thing being tuned is a skill or instruction file, there are two valid wirings. Appending the file to the system prompt isolates whether its content is good. Loading it through the app's real skill-discovery path also tests whether the model finds and uses it. A result from the first wiring says nothing about discovery, so the user picks the question and the runner is made to match.

**The stopping rule reads noise.** Under "until plateau", the loop ends once the target has improved by less than a threshold, delta, for K rounds in a row. K is at least 3, because two flat rounds are too little evidence. Delta is set above the noise floor measured before the loop begins, since a threshold finer than the eval's resolution never fires honestly. The same rule halts the loop and reports when a guardrail, meaning any other recorded metric that must hold steady, regresses outside noise.